**Scoping a customer-managed key to a Workspace's compartment**

Scoping a customer-managed encryption key (CMEK) to one Anthropic Workspace's encryption compartment needs no reference in the key configuration on GCP or Azure, where Anthropic automatically enforces the binding. With AWS KMS, for a key not bound to a user profile, the key-policy condition should reference the compartment's identifier. Terraform users find that identifier in the `compartment_id` attribute of the `anthropic_workspace` data source, part of the Anthropic Terraform provider.